**Asking Claude for a structured plan of 2-3 approaches**

To get a small, machine-readable set of subtasks, the Claude Cookbook orchestrator-workers recipe opens its planning prompt with a direct instruction and a placeholder for the user's request:

```text
Analyze this task and break it down into 2-3 distinct approaches:
Task: {task}
```

The rest of the template specifies the reply's shape. An `<analysis>` block explains the model's understanding, and a `<tasks>` block lists `<task>` entries, each one carrying a `<type>` label and a `<description>` for a worker to follow. In the Python code this template is stored in the constant `ORCHESTRATOR_PROMPT`.